Ingrid supports a small research lab and wants colleagues to message a running Claude Code session and get answers in return. That calls for a two-way channel. A channel is an MCP server that pushes events into a session, and channels are in research preview. Using the `@modelcontextprotocol/sdk` package in TypeScript, she sets `capabilities.tools` to `{}` next to the channel capability:

```ts
import { Server } from '@modelcontextprotocol/sdk/server/index.js'

const mcp = new Server(
  { name: 'your-channel', version: '0.0.1' },
  {
    capabilities: {
      experimental: { 'claude/channel': {} },
      tools: {},
    },
    instructions: 'Messages arrive as <channel source="your-channel" ...>. Reply with the reply tool.',
  },
)
```

`tools` is the standard MCP tool capability and is always `{}`; she also has to expose the reply tool itself so Claude can send messages back. A one-way channel that only forwards alerts omits `capabilities.tools`.